**Exploring a new direction while keeping the original thread**

Users of an agent product often want to experiment without losing the conversation they started with. The Claude Agent SDK for Python (v0.1.51 or later) supports this with two pieces used together: `fork_session()` makes a copy of the transcript under a new ID, and `ClaudeAgentOptions.resume` continues that copy through `query()`. New turns belong to the fork, so the source stays as it was. A sidebar built on `list_sessions()` then shows two entries with independent histories. In the Claude Cookbook demo, these were "Worktree CLI names (round 2)" for the fork and "Worktree CLI naming brainstorm" for the original.